**Method note: what the Activity Feed can and cannot show about a leaked key**

Investigating a leaked Compliance Access Key or Admin API key for the Claude Compliance API involves three actions. Delete the key immediately, audit the Activity Feed (the organization's record of activity events) for what the key did, and rotate any downstream credentials that the key could reach. This note covers the audit and how far its results can be trusted.

*First search: Compliance API calls.* These are recorded as `compliance_api_accessed` activities, so the query can be narrowed by type:

```
GET /v1/compliance/activities?activity_types[]=compliance_api_accessed
```

Narrowing to one key happens in your client. Each activity has an `actor` object that says who performed it. Keep the activities where `actor.type` is `api_actor` and `actor.api_key_id` matches the compromised key.

*Second search: Admin API calls.* If the leaked credential is an Admin API key, the first search misses part of its history, because its calls to the Admin API appear under other activity types. Run the query again without the `activity_types[]` filter, and keep the activities where `actor.type` is `admin_api_key_actor` and `actor.admin_api_key_id` matches the key. That ID has a different prefix from the key's `api_key_id`, so the value used in the first search can't be reused here.

*Reporting the result.* Some calls to the Compliance API leave no activity in the feed, and this includes calls that succeed. Matches show that the key was used, but an empty result doesn't show that it was unused. A finding should read "no recorded activity was found for this key", and the downstream credentials are rotated whatever the searches return.